An event-planning agent on Claude Fable 5.2 regenerates its "remaining venue options" note from live data whenever it assembles a request, including the copies in old turns. It also delegates catering research to sub-agents whose saved transcripts skip system messages. Both habits lose reasoning.

Fable 5.2 has preserved thinking: the Claude API checks each `thinking` block against every message that came before it. Rewording a reminder already sent, rebuilding it from current state, or deleting it is an edit like any other, and it invalidates the thinking after it. The stored copy goes back exactly as first sent, and new information arrives in a newly appended message.

The rule covers any mid-conversation `role: "system"` message. Persist each one with the transcript and replay it on later requests, in the sub-agents' transcripts as well as the main one.